**Q: Do I need a job that re-uploads my documents to Claude every so often to keep the file IDs alive?**

No refresh job is needed. A file uploaded to the Claude Files API persists until one of two things happens: you delete it, or it reaches its expiry. Expiry is optional and is set at upload time with `expires_in_seconds`, so a file uploaded without that parameter stays until it is deleted. In the TypeScript SDK (0.119.0 or later, no beta header), deletion takes the file's ID:

```typescript
await client.files.delete("file_011CNha8iCJcU1wXNR6q4V8w");
```

Since files without an expiry remain until removed, the housekeeping worth having is a cleanup step. Total storage is limited to 1 TB per organization.